# How to Build a Slide Deck the applying-brand-guidelines Way

The applying-brand-guidelines example skill, found in the anthropics/claude-cookbooks repository, gives Claude a six-step routine for creating any document in the style of its made-up company, Acme Corporation. Here the routine is followed for a PowerPoint presentation.

1. **Start with brand colors and fonts.** Charts in the deck will draw on brand colors exclusively.
2. **Apply the appropriate template structure.** Four slide templates are available: title slide, section divider, content slide and data slide.
3. **Include the logo on the first page or slide.** For a deck, that means the opening slide.
4. **Use consistent formatting throughout.** Margins are 0.5 inches on every side, and a slide carries 6 bullet points at most.
5. **Review against brand standards.**
6. **Ensure a professional appearance.**

## Writing the slide text

Four qualities define the voice. Text should be professional, meaning formal but approachable; clear, meaning simple and free of jargon; active, meaning active voice and oriented toward action; and positive, meaning centered on solutions and benefits. Ready-made phrases are supplied as well. A deck might open with "At Acme Corporation, we..." and close with "Thank you for your continued partnership."

## What to leave out

Several elements are banned, two of them conditionally. Animations and transitions are excluded unless specified, and clip art or stock photos are excluded without approval. The remaining bans are stated without conditions: Comic Sans, Papyrus or decorative fonts, rainbow colors or gradients, and any competitor branding or references.